Agent productivity, in the evaluation of a new support ticket routing system such as one built on Claude, looks at how many tickets support agents handle effectively once it is in place. Track tickets resolved per agent per day or per hour and aim for a 10–20 percent improvement. Cost per ticket is the average cost of resolving each ticket. Its benchmarks vary widely, though many organizations aim for a 10–15 percent reduction after adopting improved routing.